**Q: I liked "Remy, the cheerful Returns Concierge" in the single-agent-loop-kit support-desk example. What happens to Remy and the other agent personalities when they fold?**

A: They're dropped, because the main prompt owns the voice. The plan from the 2026-10-09 audit lists Remy, the "Greetings, valued customer!" opener, "ACCOUNT AGENT." and the "You are the X specialist" openers in orders, shipping and diagnostics as persona and tone to drop. It notes that the router rewrites every reply, so Remy's persona wasn't reaching customers anyway. Instructions about other agents go away with the agents. These include the router's specialist list and its rule "You MUST NEVER answer a customer question yourself", which goes with the first fold.